The Connector Placeholder Convention is what the portfolio-rebalance-review skill, from Anthropic's Claude for Financial Advisors plugin, follows when no portfolio system is connected. Claude is to say: "This is where I'd make a call out to [system] to pull [holdings/performance], but it isn't connected in this session." It next offers to search the firm's document store for an existing export or statement. Only if nothing turns up does it request a CSV/PDF export, a custodian statement or pasted holdings. The review proceeds with whatever arrives, and anything still missing is marked "— pending [connector]".